**Q: I'm writing a validator for hook payloads in the TypeScript Agent SDK. What are the exact fields and types for `MessageDisplay`, and are any optional?**

`MessageDisplayHookInput` combines `BaseHookInput` with the literal `hook_event_name: "MessageDisplay"` and five fields, none of which is optional. Three are strings: `turn_id`, `message_id` and `delta`. The `index` field is a number and `final` is a boolean. Your validator should therefore require all five and should not expect a field called `message`, which appears on other inputs such as `NotificationHookInput` but isn't declared among these.

```typescript
type MessageDisplayHookInput = BaseHookInput & {
  hook_event_name: "MessageDisplay";
  turn_id: string;
  message_id: string;
  index: number;
  final: boolean;
  delta: string;
};
```